**Seeing each request before it goes through**

Omar, an executive assistant, uses Claude Cowork with a calendar connector and wants to sign off personally before Claude moves his director's meetings. The mode for this is "Manually approve," or Manual, chosen from the mode selector in the chat box. Claude pauses and asks for approval, and Omar reviews each request and picks Allow or Deny. What happens depends on the permission set for each connector tool:

- "Always allow": approved.
- "Needs approval": Claude asks for permission.
- "Always ask": Claude asks for permission.
- "Blocked": denied.

Manual is the way to approve every "Needs approval" action yourself, since Auto mode lets those run unless an automated check flags them as risky. Omar should confirm that the rescheduling tool isn't set to "Always allow," because Manual approves those tools.